Rafael builds data-entry automation for a furniture wholesaler's order screen. Two small needs keep coming up: putting a product description into a field, and finding out where the pointer currently sits after a dialog has opened.

Both have their own action in the computer toolset of the Claude beta Messages API. The `type` action, with input `BetaComputerTypeInput`, types a string of text on the keyboard. The string goes in its `text` field:

```json
{
  "type": "tool_use",
  "id": "example_id_2",
  "name": "type",
  "toolset_name": "computer",
  "input": {"text": "Oak dining table"}
}
```

The block's `type` field is `"tool_use"`, while the action is identified by `"name": "type"`.

For the pointer question, the `cursor_position` action, with input `BetaComputerCursorPositionInput`, gets the current (x, y) pixel coordinate of the cursor.